Typing an API key into Claude Desktop on third-party (3P) again during a period without secure storage (Keychain, DPAPI, GNOME Keyring, or KWallet) works, but the fix may not last. The key goes to disk unencrypted and takes effect once the app restarts. Encryption follows at the first launch that finds secure storage available. From then on, a launch that lacks secure storage brings back the banner **Claude can’t read your saved key**.